No reasoning before the answer, but progress updates that still come as thinking blocks: that is the least up-front thinking Claude Sonnet 5.5 offers on the Messages API. It is available when effort is `high` or below. The `"disabled"` value used by Claude Haiku 5.5 is not the one to send here, because this model's value is `"between_tools"`. With the Anthropic Python SDK:

```python
import anthropic

client = anthropic.Anthropic()

response = client.messages.create(
    model="claude-sonnet-5-5",
    max_tokens=1024,
    thinking={"type": "between_tools"},
    messages=[{"role": "user", "content": "Bug or feature request? The export button does nothing."}],
)
```